A tidy refactor of an auto-parts fitment checker replaced a nested block with an early exit: `if (seenEventIds.has(event.id)) continue`. Since then, some reconnected requests never return, although the agent finished its answer.

The early exit is the cause. A Claude Managed Agents client that reconnects reads the history with `events.list()` and records the IDs. If the terminal event was in that history response, `continue` skips it on the live stream, the break below never fires, and the loop can hang forever.

The seen-ID check should wrap the handler and nothing else, as in this TypeScript loop body:

```ts
if (!seenEventIds.has(event.id)) {
  seenEventIds.add(event.id)
  handle(event)
}
if (event.type === 'session.status_terminated') break
if (event.type === 'session.status_idle' && event.stop_reason.type !== 'requires_action') break
```

With this shape a duplicate is not handled twice, and it is still tested against both exit conditions.